On native Windows, Claude Code has to be at v2.1.234 or later before Claude can pass messages between your sessions. The threshold is lower elsewhere: v2.1.224 is the minimum on macOS and Linux, and Linux running inside WSL 2 follows that same number instead of the Windows one. These are the operating-system requirements for cross-session messaging, which is offered on all three systems. Run `claude --version` to see which version is installed; your provider and configuration can add further conditions.